An auction house keeps its lot catalogue and bid history behind a remote MCP server, a service that hosts tools an AI model can call. Its developer wrote a relay that catches each tool request from Claude, forwards it to that server and posts the answer back. The relay is now the flakiest piece of the product.

The MCP connector, a beta feature of the Claude Messages API, covers this job. It lets Claude call tools hosted on a remote MCP server directly from the Messages API, and Anthropic makes the MCP connection server-side, so the application does not open that connection itself.

Because the connector is in beta, the request goes through `client.beta.messages.create(...)` and carries the beta flag `mcp-client-2025-11-20`. In the Python SDK that is `betas=["mcp-client-2025-11-20"]`. The request also describes the server in `mcp_servers` and references it from `tools` with an `mcp_toolset` entry.